**A 400 for a group direct message, and setup before attaching, in Claude Tag**

A 400 response is what the beta Claude Tag organization API gives to an attempt to attach a Bundle to a group direct message, since that kind of conversation takes no Bundle. Slack channels and Slack workspaces can take one, provided they have been set up beforehand. The act of attaching does not perform channel setup. Both rules belong to the Attach Bundle endpoint, a POST to `/v1/organizations/claude_tag/bundles/{bundle_id}/targets`.